**Q: `claude plugin list` is showing `Failed to load hooks from` followed by a path. A coworker got `Hook load failed`. Are these different bugs, and what do we do?**

They're handled the same way. Claude Code reports hook load failures in the `/plugin` **Errors** tab or in `claude plugin list` with wordings such as `Couldn't load hooks from <path>`, `Failed to load hooks from <path>`, and `Hook load failed`.

For each of them, fix the problem that the message names. Two examples are invalid JSON and a missing top-level `hooks` key. If you're the plugin's author, `claude plugin validate <plugin-directory>` catches a JSON syntax problem in `hooks/hooks.json` before you publish.